Analyses in Concentriq LS have two tools on Claude's side, `get_ias_analysis` and `list_ias_analyses`. Search status has `get_search_status`, the user guide URL has `get_user_guide_url`, and the user's notification settings have `get_user_notification_settings`. Claude gets this set of five through the Concentriq LS plugin, a Claude marketplace listing that connects Claude to Concentriq LS so users can search, annotate and get insights on their pathology images.